Whatever Claude remembers in a local Claude Code or Cowork session under the HIPAA configuration lives on the member's own machine, never syncs to that member's Claude account, and persists until a person deletes it. This describes two features in Claude Enterprise organizations with the configuration applied: auto memory in Claude Code and project memory in Cowork. Members can use them without separate action from an Owner. Because the Business Associate Agreement (BAA) covers both, they can be used while processing protected health information (PHI).